# Support transcript: a migration script that keeps stopping

*An application developer talks with the operator of a self-hosted Claude Managed Agents server.*

**Developer:** The agent answered my first message, tried a shell command, and then nothing happened. I got no error.

**Operator:** No worker was polling your environment. The worker is the process that executes tools like `bash`. Claude can reply without one, but the session waits silently at the first call that needs it. I've started a worker, and your session will resume when it runs that call.

**Developer:** It resumed. Now a `bash` call was denied, and I never saw a prompt, even though the permission policy is `always_ask`.

**Operator:** Did the command come from pasted text or a Windows file? Non-breaking spaces and Windows line endings are the likely causes. Some invisible or control characters can hide text, so under `always_ask` the server denies such a command outright. Tell the agent to write those characters as escape sequences.

**Developer:** That worked. The next turn ended with `tool_use_limit_reached_error`, and the message starts with `This turn stopped because 5 model responses`.

**Operator:** That wording means the replies ran out of room in the middle of a tool call. Request the script in smaller pieces. A `user.message` gets the session going again.

**Developer:** I could have my client send that message every time the error appears.

**Operator:** Set a session budget if you do. Without one, the session can spend an unlimited amount. The budget's amount is in cents, so "500" is $5.